**No need to paste the analysis in again**

After an hour of working through churn data with Claude, a customer success lead needs a deck for Friday. She starts copying the findings into a fresh prompt so that Claude will know them.

That copying is unnecessary. She can create an artifact, an output such as a deck, design or doc, by describing it in any Claude conversation, including this one. The Output menu in the composer lets her pick a design, slides or a doc. Alternatively, she can start from the Artifacts tab, pick a design, deck or doc, and describe the need.

Claude uses the context it already has: shared files, the conversation so far, project knowledge and connected tools. Designs, decks and docs require a paid plan with those experiences turned on, including by the admin on Team and Enterprise.